With the Usage and Cost Analytics API, a Claude Platform organization tracks usage and costs for each workspace, the unit that separates projects, environments or teams under centralized billing. The default workspace, which every organization has, gets no special treatment in this API: its usage and costs are reported under its own ID, a `wrkspc_`-prefixed value like that of any other workspace. The legacy Usage and Cost API behaves differently, because its reports show `null` as the `workspace_id` of the default workspace.